**Q: Does the Bio-Research plugin's risk skill ever say to just drop a project?**

In one case it does. The Risk Assessment and Assumption Analysis skill in Anthropic's Bio-Research plugin offers this rule of thumb: "If you have a risk level 5 assumption three years out, pick another project." Level 5 is the top of the skill's 1-5 scale and marks an assumption as very unlikely to hold, with less than 10% confidence. High risk alone is handled differently. In Phase 5, Risk Mitigation Strategies, the skill directs Claude to help the user develop mitigation strategies for each high-risk assumption, meaning each one scored at level 4 or 5.